**Claude Desktop overriding the `claude` command on Windows**

Older versions of Claude Desktop on Windows may register a `Claude.exe` in the `WindowsApps` directory. That executable can take priority on your PATH, the list of locations searched when you type a command, over the Claude Code CLI. The result is that typing `claude` in a terminal opens the Desktop app rather than starting Claude Code. Updating Claude Desktop to its latest version fixes the conflict.